**Q: Before we adopt async tools, could someone tell me what we'd lose? Our Claude stack uses message threads, server-side fallback, inference hooks, and we swap tools mid-conversation.**

On the Claude Messages API, the four features line up with async tools like this:

- **Mid-conversation tool changes:** supported, with specific rules for a tool that you add or withdraw.
- **Message threads:** supported with limits. A thread is short-lived, so a call that runs for minutes can outlive it, and the request with its late result then returns a 404 error.
- **Server-side fallback:** supported with limits.
- **Inference hooks:** available only to Claude Enterprise organizations.

Check your organization type for the hooks, and review the thread and fallback limits against your design.